Someone who keeps explaining the same workflow to Claude can teach it once and reuse it afterward. Claude Desktop in Claude for Government supports this by packaging the workflow as instructions, optionally accompanied by scripts and resources. When a task matches the package, Claude loads it. This reusable package is called a skill.